Diego's validator hits a tool definition that points to a schema on a remote site it will not contact. To quiet the error, he adds a shortcut: when a pointer cannot be followed, accept whatever data arrives.

That shortcut goes against Model Context Protocol (MCP) proposal SEP-2106 (Final, created 2026-01-06). The pointer is a `$ref`, the JSON Schema keyword for referring to another schema, and implementations MUST NOT automatically fetch one that resolves to a network URI. Unresolved references are therefore something his code has to handle. The proposal says that schemas failing to validate because of an unresolved external `$ref` SHOULD be rejected rather than silently treated as permissive.

Diego should remove the shortcut and reject the schema. Same-document references such as `#/$defs/Foo` or an internal `$anchor` are not network references and can still be resolved normally.